**Q: Footnote format for slides built with the pitch-deck skill in Anthropic's financial-services repo?**

It is two lines, sources first and notes second. The pitch-deck skill, part of the Pitch Agent plugin in the anthropics/financial-services GitHub repository, fills investment banking PowerPoint templates from source data and prescribes this pattern:

```
Sources: [Source 1] (Year), [Source 2] (Year).
Notes: (1) [First note]; (2) [Second note].
```

Each source carries its year in parentheses, and commas separate the sources. Notes are numbered in parentheses and separated by semicolons. The skill's own example reads:

```
Sources: Grand View Research (2024), Mordor Intelligence (2024), Markets and Markets (2023).
Notes: (1) Excludes hardware revenue; (2) Includes both B2B and B2C segments.
```